**Identifying the machine behind a Claude Code session**

To tell which computer a Claude Code session ran on, the exported OpenTelemetry metrics, events and traces can carry the machine's name and ID as resource attributes. Claude Code doesn't add them unless asked, and the option is available from v2.1.326 onward. Setting `OTEL_RESOURCE_INCLUDE_HOST` to `1` turns it on.

```bash
export CLAUDE_CODE_ENABLE_TELEMETRY=1
export OTEL_RESOURCE_INCLUDE_HOST=1
```